The `/client-comms-log` skill, which belongs to the legal-clinic plugin in Anthropic's claude-for-legal repository, does not handle privileged or attorney-only notes. It maintains a per-case log of communications between a law school clinic and its clients. When a student needs to record strategic thinking about a case, the skill directs that material to the case's internal analysis file and keeps it out of the communications log.